**Where does the MCP server URL go for Claude Managed Agents on Bedrock? And the credentials?**

You don't give a URL. With Claude Managed Agents on Amazon Bedrock, which is in beta, an MCP server is an Amazon Bedrock AgentCore Gateway, the AWS service that supplies agents with their MCP tools. You identify it by its Amazon Resource Name (ARN).

The credentials for the tools are held by the gateway, and the gateway also determines what the tools are named. Access to those tools depends on the session's IAM role and on the gateway's own authorization. If you're adapting an MCP connector setup written for the Claude API, expect to replace each server URL with a gateway ARN.